Only 0-20% of tasks could be handed over completely to AI, according to developers' own reports of what they were able to "fully delegate." That share sat well below how often they used the technology, since AI figured in roughly 60% of their work. The two numbers appeared in Anthropic's January 21, 2026 article on agentic coding trends, which credited them to research from the company's Societal Impacts team.